The remote session transcript in the Compliance API is where a subagent's tool calls are found for a Claude Enterprise cloud session. A subagent is what Claude delegates work to, and its connector calls, web calls, and other tool calls appear in the transcript without a mark saying they were a subagent's. The chat itself includes only the delegation, its result, and the files and artifacts the subagent creates or sends. Calls inside a skill or another subagent that the subagent runs are not always returned.